Marta administers Claude for a logistics company on Claude Enterprise. An old freight-quoting add-on was retired last spring, and she wants it gone for good, with none of its past versions left behind. Normally she would remove it by hand in claude.ai, but this cleanup runs from a script.

The Delete Plugin endpoint of the Plugins API does this job: `DELETE /v1/organizations/plugins/{plugin_id}`. It permanently deletes the Plugin and every version it holds, with exactly the same result as an administrator deleting it in claude.ai. Marta's script needs an Admin API key with the `write:plugins` scope, and the Plugin must be in a `manual` marketplace. Because the deletion is permanent, she should use it only when she has no plan to bring the Plugin back. The Plugins API is available to Claude Enterprise organizations only, and not to those with HIPAA readiness enabled.